**If the container's network is sealed, are files on the browser machine out of reach?**

They are still reachable if your driver opens `file:` URLs. With the browser toolset (beta, in Anthropic's Python and TypeScript SDKs), a `file:` URL lets Claude read files on the browser host, and egress rules on the container don't stop it.

`javascript:` URLs leave a similar gap. One of those runs script in the current page even when `javascript_exec` is off, and egress rules don't stop that either. The SDK doesn't check schemes, so your driver has to refuse `file:`, `javascript:`, and any other scheme you don't intend to open. For most drivers, `http` and `https` are enough.